# Decision guide: reading a Claude Tag access failure

Several different failures in Claude Tag, Claude's Slack presence, get reported to admins as an access problem. The wording and location of the message show where to look.

**Does Claude use the service in one channel but say it has no access in another?** Look at where the connector applies. Access is set per place, and a channel gets a connector from its own page, its workspace, or a bundle (a group of access items) that applies there. The failing channel probably has none of these.

**Does Claude say it has no GitHub access or can't find a repository?** Check three things in order: whether the repository is granted to the channel, whether a fresh thread works, and whether the GitHub App installation covers the repository. The same order holds when GitHub worked earlier and then stopped.

**Did Claude post "I hit an authentication error and couldn't finish this turn"?** Claude's own request failed an authentication check mid-turn, and the work completed so far is kept. A temporary condition such as a GitHub rate limit on the session's requests is the usual cause. Repetition points to a repository that the session likely can't reach. Don't read this notice as a fault in a connected service.

**Does a tool error appear inside Claude's reply?** That is how Claude reports a connected service whose credential has failed.

**Did a direct message get "Your Claude account is connected, but it doesn't have access in this organization"?** The sender's seat doesn't qualify for DMs, which run on the user's own claude.ai account.